**We're scoping a project on Zoom's real-time streams and I'm curious: what kinds of data can we pull in, and what tends to go wrong?**

Five media types can be configured in Zoom Realtime Media Streams (RTMS), as listed by the zoom-rtms skill in the Zoom plugin of the anthropics/knowledge-work-plugins repository: audio, video, transcript, chat and screen share. Their configuration is covered in the skill's `references/media-types.md`.

As for what goes wrong, the skill names three common issues for troubleshooting: connection problems, duplicate webhooks and missing data. It sends readers to `troubleshooting/common-issues.md` for those, a file it describes as an FAQ with solutions that also includes a diagnostic checklist for connection errors.